The `cold-start-interview` skill of legal-builder-hub, a plugin in Anthropic's anthropics/claude-for-legal repository, names three occasions for its use: a fresh install, a user saying "get me started" or "what should I install", and a repeat of the integration-availability check after an MCP connector has been added or removed. Its front matter carries an argument hint with two optional arguments:

```
argument-hint: "[--redo] [--check-integrations]"
```